**Design note: planning one long analysis chat in Claude**

**Goal.** An analyst on a paid Claude plan wants to load a large set of reports into one conversation and ask questions about them over an afternoon.

**Constraint 1: the context window.** Length limits in Claude come from the context window, which functions as Claude's working memory. It determines how much content Claude can process and remember at once in a single chat.

The window's size depends on the model, so the choice of model comes first. On paid plans, the newest models support a context window of up to 1M tokens, while other models support 500K or 200K tokens. The plan should leave room below the stated figure, because a portion of the window is always reserved for Claude's response. On a model with a 200K token window, for instance, the longest possible conversation is slightly under 200K tokens.

**Constraint 2: usage consumed.** Material that fits in the window still counts against usage limits, which cap interaction with Claude over time. Four factors that affect usage all appear in this plan:

- the length and complexity of the conversation, both high here;
- the features the analyst uses;
- the Claude model chosen;
- the effort level selected.

**Decision.** The analyst picks a model whose window exceeds the reports plus the expected discussion, with margin for replies. The model is a shared variable, since it sets the window size and also influences how much usage the afternoon consumes.